**Worked example: tracing a compaction through a Python tool runner loop**

An Anthropic Python SDK tool runner searches a documentation site with `search_docs`, a `@beta_tool` function. It uses the `compact-2026-09-04` beta to summarize its history, which is called compaction.

```py
runner = client.beta.messages.tool_runner(
    max_tokens=1024,
    model="claude-sonnet-5-6",
    betas=["compact-2026-09-04"],
    tools=[search_docs],
    messages=[{"role": "user", "content": "Find every page that mentions rate limits."}],
)
for message in runner:
    if message.stop_reason == "compaction":
        print(message.content[0].content)
        print(message.usage.iterations)
    if message.usage.input_tokens > 100_000:
        runner.compact_before_next_turn()
```

Suppose one message reports 104,000 input tokens and requests another search. The call to `compact_before_next_turn()` only schedules the compaction, so that search still runs. Had the turn stopped on `pause_turn`, it would be resumed and finished first. The runner then requests the summary and replaces its history with the response.

The next message is that response. The first `print` shows the summary and the second shows what it cost, since the top-level `usage.input_tokens` and `usage.output_tokens` are 0. A further `compact_before_next_turn()` call on this message would do nothing, and the message isn't counted towards `max_iterations`.

Other endings change the trace. If the 104,000-token turn were the last, the runner would compact and stop. If the run ended on a turn cut off at `max_tokens` with tool results never sent, it would skip the compaction with a warning. With the resumption beta, the same happens when the last complete block is thinking or a server tool's call or result. A `break` or reaching `max_iterations` skips it as well. If no summary came back, the runner would log a warning and leave the history alone.